**Added `block_binding` as the error suggested, now a different 400**

*Claude Fable 5.2 told me to set `prefix_mismatch_behavior` to "drop_block". I did, and now the error ends with `block_binding: Extra inputs are not permitted`. Typo?*

The beta header is missing. `"drop_block"` is the Claude API's alternative to stripping thinking blocks yourself after a "bound to a different conversation" 400, which is raised when history changed after a thinking block was produced. The field is accepted only under the beta `thinking-binding-controls-2026-08-01`; without it, the field causes exactly the 400 you quote.

Send the header:

```
anthropic-beta: thinking-binding-controls-2026-08-01
```

Resend with this in the body:

```json
"thinking": {
  "type": "adaptive",
  "block_binding": {"prefix_mismatch_behavior": "drop_block"}
}
```

You still need to stop your harness from editing history.